**Denied calls in a session that cannot prompt (TypeScript Agent SDK)**

Two setups leave a session without a way to ask for approval: supplying neither a `canUseTool` callback nor a `permissionPromptToolName` tool, and setting `permissionPrompts` to `'none'`. In either one, a call to an in-process MCP tool marked `permission_policy: "always_ask"` is rejected if nothing has approved it yet. A `PermissionRequest` hook can still let the call through by allowing it. Per-tool policies of this kind start with Agent SDK v0.3.301 and Claude Code v2.1.301.